New developers at a game studio are told to start in the organization's default workspace, and one of them asks whether its API key option was recently switched off. The technical director checks the Compliance API. `GET /v1/compliance/activities` returns `ClaudeOrganizationSettingsUpdated` activities, whose `updates` array uses the type `default_workspace_settings` for a change to the default workspace setting:

```json
{
  "type": "default_workspace_settings",
  "previous_value": { "enable_api_keys": true },
  "current_value": { "enable_api_keys": false }
}
```

The boolean is nested one level down. Each of `previous_value` and `current_value` is an optional object or null, and the object contains the optional boolean `enable_api_keys`, whose default is `true`. A parser should read `current_value.enable_api_keys` instead of treating `current_value` as a flag, and it should confirm first that the object is not null.